Luis teaches a programming workshop and is building an extension that resets the conversation between exercises, blocks an accidental wipe mid-exercise, and shows whether the assistant is occupied.

Claude Code 2.1.333 gave mods, the plugin code that extends Claude Code, three pieces for this. `$.session.load` lets a mod resume, clear, branch or rewind the conversation between turns. The `session.load` event covers `/resume`, `/clear`, `/branch` and `/rewind`, and a mod can veto it, which is how Luis blocks a stray `/clear`. The `session.state` event reports busy, waiting or idle, and `state` also appears on `$.session.info()`.

One side effect deserves a check: existing hooks on `*` or `session.*` now hear both events, so any wildcard hook that Luis wrote earlier will receive them.